**Q: Isn't the whole point of AI in research to finish the same projects faster?**

Speed is only part of it, according to Claude Academy's AI Fluency for Scientists (beta). Lesson 32, "Think more ambitiously: level up your ideas," is a 2-minute lesson teaching that you can use AI to make an idea more ambitious, not only to carry it out more quickly. When AI speeds up the work, doing the same project sooner is just one of your options. The lesson has you ask Claude for versions of an experiment that pursue the larger outcome, do the work more thoroughly, or borrow methods from other fields.